**Long-running queue consumer on Kubernetes, up for weeks. The projected token has `expirationSeconds: 600`. Must I rebuild the Anthropic client or restart the pod to keep calling Claude?**

Neither step is needed with Workload Identity Federation (WIF). Kubernetes writes a fresh JWT to the mount path and rotates it before `expirationSeconds` elapses. The Anthropic SDK reads that token from disk on every exchange, using the path in `ANTHROPIC_IDENTITY_TOKEN_FILE`, so each exchange uses the file's current contents. It also refreshes the resulting Anthropic access token automatically.

This depends on the pod's WIF environment variables being in place: `ANTHROPIC_IDENTITY_TOKEN_FILE`, `ANTHROPIC_FEDERATION_RULE_ID`, `ANTHROPIC_ORGANIZATION_ID`, `ANTHROPIC_SERVICE_ACCOUNT_ID` and `ANTHROPIC_WORKSPACE_ID`. The last one is required when the rule covers multiple workspaces.